**Design note: adding structured results and output schemas to our MCP tools**

**Context.** Our Model Context Protocol (MCP) server targets specification version 2026-07-28. A tool result in this version has two places for data. The `content` field carries unstructured material as a list of items, which may be of several different types. The `structuredContent` field carries structured material. So far our tools have filled in only `content`.

**Proposal.** Tools whose results have a stable shape will also populate `structuredContent` and declare an `outputSchema`, an optional JSON Schema in the tool definition that describes the expected output.

**Allowed shapes.** The field is not limited to objects. An array, a string, a number, a boolean or null is equally acceptable, since `structuredContent` may be any JSON value. A tool that counts records can therefore return a bare number. Where a tool defines an `outputSchema`, the value has to conform to it.

**What the schema gives us.** An output schema helps both clients and LLMs handle a tool's structured output in four ways:

1. Responses can be validated strictly against the schema.
2. Type information is available, which improves integration with programming languages.
3. Clients and LLMs get guidance on parsing and using the returned data properly.
4. Documentation and the developer experience improve.

**Terminology.** This work does not involve the LLM technique called "structured outputs", in which a schema constrains what a model generates. Our server code writes `structuredContent` as result data, and the two concepts are unrelated despite the overlapping word.